# Decision Guide: Aspect and Resolution for Zoom Canvas API Video on Windows

When a Windows application subscribes a window to a user's video with the Zoom Video SDK's Canvas API, it passes an aspect option and a resolution option to `subscribeWithView`. The rendering example in the Zoom plugin's Video SDK skill (`partner-built/zoom-plugin` in `anthropics/knowledge-work-plugins`) describes the choices.

**Starting point.** The example recommends `ZoomVideoSDKVideoAspect_PanAndScan`, a smart crop that it calls the balanced option, together with `ZoomVideoSDKResolution_Auto`, which leaves the resolution to the SDK:

```cpp
ZoomVideoSDKErrors err = canvas->subscribeWithView(
    hwnd,
    ZoomVideoSDKVideoAspect_PanAndScan,
    ZoomVideoSDKResolution_Auto
);
```

**Choosing another aspect.** If the whole picture must be visible, `ZoomVideoSDKVideoAspect_Original` shows the full video with letterboxing or pillarboxing. If the window must be fully covered, `ZoomVideoSDKVideoAspect_FullFilled` fills it, at the cost of possible cropping. Where preserving the aspect ratio is the goal, `ZoomVideoSDKVideoAspect_LetterBox` adds black bars.

**Choosing a fixed resolution.** Five fixed sizes are listed, each matched to a use:

| Use | Option | Size |
|---|---|---|
| Thumbnails | `ZoomVideoSDKResolution_90P` | 160x90 |
| Small previews | `ZoomVideoSDKResolution_180P` | 320x180 |
| Standard | `ZoomVideoSDKResolution_360P` | 640x360 |
| HD | `ZoomVideoSDKResolution_720P` | 1280x720 |
| Full HD | `ZoomVideoSDKResolution_1080P` | 1920x1080 |

A thumbnail that has to show the uncropped frame, for instance, would combine `ZoomVideoSDKVideoAspect_Original` with `ZoomVideoSDKResolution_90P`. The example's own `VideoCanvasManager` class uses the recommended PanAndScan and Auto pair for both the local user's video and remote users' video.